**I figured a subagent's history was just part of the main conversation's log. Is that where it lives?**

It lives apart from it. In the Claude Agent SDK, a subagent is a separate agent instance that the main agent spawns for a subtask, and subagent transcripts are stored in separate files. They persist independently of the main conversation. A cleanup period, `cleanupPeriodDays`, applies to them. Separate storage doesn't remove the link to the session. Each `query()` call starts a new session by default, so to access a subagent's transcript you must pass the original session ID in the `resume` option. To continue the subagent, also include its agent ID in the prompt.